# Two alerts for waiting sessions in Claude Code self-hosted environments

A Claude Code self-hosted environment (public beta on Team and Enterprise plans) executes cloud sessions on your own hosts through a process called the runner. With on-demand runners, a second process, the orchestrator, starts runners as sessions queue. Two Prometheus alerts of severity `warning` describe that queue. Both apply to on-demand runners only, and neither needs an edit for the namespace.

`ClaudeOrchestratorSessionsWaiting` watches how many sessions lack a runner, and it fires once that number has stayed above 0 for 10 minutes. The word `pool` in its metric name refers to the environment.

```yaml
- alert: ClaudeOrchestratorSessionsWaiting
  expr: |
    max by (namespace) (
      claude_code_self_hosted_orchestrator_pool_pending_sessions
      and on (instance)
      max_over_time(claude_code_self_hosted_orchestrator_connected[2m]) == 1
    ) > 0
  for: 10m
  labels: {severity: warning}
```

In an environment where some session is always waiting, raise the `> 0` to a value above the number you usually see.

`ClaudeOrchestratorQueueWaitHigh` watches how long the waits last. It fires when more than 1% of queue waits in the last 10 minutes exceeded 160 seconds and that condition holds for 5 minutes.

```yaml
- alert: ClaudeOrchestratorQueueWaitHigh
  expr: |
    histogram_quantile(0.99, sum by (namespace, le) (
      rate(claude_code_self_hosted_orchestrator_session_queue_wait_seconds_bucket[10m])
    )) > 160
  for: 5m
  labels: {severity: warning}
```

The first alert has a blind spot: about 2 minutes after the last orchestrator in the namespace disconnects, `ClaudeOrchestratorSessionsWaiting` stops firing. For that reason the sample alert `ClaudeOrchestratorDisconnected`, which signals that an orchestrator cannot reach the Anthropic control plane, should stay loaded beside it.